An esports tournament platform is adding a standby cluster for the stack that lets claude.ai reach its match-results server. The signing files made for the first cluster still exist, and the engineer would like to avoid another round with the Owner.

A Claude Enterprise MCP tunnel allows this under "Your own CA". A certificate authority (CA) that was created for this option can serve another install, as when several clusters share it, on two conditions: it's active on the tunnel, and setup hasn't refused it.

In that case the engineer skips creating a CA and adding it to the tunnel. In the new install's `values.yaml`, the `certificates` block becomes `caSecret: tunnel-ca`, and the existing `ca.crt` and `ca.key` go into the Secret:

```bash
kubectl -n mcp-tunnel create secret generic tunnel-ca \
  --from-file=ca.crt --from-file=ca.key
```

The last step is deleting the working copy of `ca.key`.